Priya runs a small tutoring business and has an idea for a tool that would plug into the video calls her tutors hold on Zoom. She does not know where such a tool is registered or how it would reach other users.

The place she needs is the Zoom App Marketplace at marketplace.zoom.us. The Zoom plugin, a partner-built Claude plugin kept in Anthropic's knowledge-work-plugins repository on GitHub, describes the Marketplace as where developers create, configure and publish Zoom apps. The plugin's general skill carries a reference file, `marketplace.md`, devoted to navigating this developer portal. It covers getting started, the portal's sections, SDK downloads, credentials and publishing. One site therefore serves Priya from the first draft of the app to its public release. For developer documentation, the same file points to https://developers.zoom.us/.